Once a Zoom refresh token has expired or been revoked, the user must authorize the app again, and the app should send them back through the OAuth flow. The Zoom plugin's authentication guide (Anthropic's knowledge-work-plugins repository) detects this situation in the `catch` block around a refresh call and responds with `redirectToOAuth()`:

```javascript
if (error.response?.data?.error === 'invalid_grant') {
  redirectToOAuth();
}
```

The error value that identifies a dead refresh token in this check is `invalid_grant`.